The S2S OAuth Basic example file sits in the oauth skill of the partner-built Zoom plugin for Claude, at `partner-built/zoom-plugin/skills/oauth/examples/s2s-oauth-basic.md` in the GitHub repository anthropics/knowledge-work-plugins. S2S stands for server-to-server. The file holds no code of its own. For implementation details it sends readers to the skill's `concepts/oauth-flows.md` file and to four official Zoom sample repositories on GitHub:

- https://github.com/zoom/oauth-sample-app
- https://github.com/zoom/server-to-server-oauth-token
- https://github.com/zoom/server-to-server-oauth-starter-api
- https://github.com/zoom/user-level-oauth-starter